At Code w/ Claude 2026, the talk about pairing domain expertise with Claude to top a global classification benchmark is given by Federation's CEO and founder. The team in the story has two people, and the ranking it claims is #1. That session carries the full title "The 1% problem: How domain expertise + Claude let a 2-person team hit #1 on a global classification benchmark".